Renaming a Claude Tag Bundle, or editing its description or instructions, does not require resending every field: whatever the request omits keeps its current value. Emptying a field works differently, since `description` and `instructions` are cleared when they are sent as null or as an empty string. These partial-update rules belong to Update Bundle, which Anthropic's beta organization API exposes as `POST /v1/organizations/claude_tag/bundles/{bundle_id}`.